Leo is a product designer who fixes small front-end bugs himself. He copies a screenshot of a misaligned button to his Mac's clipboard, clicks into Claude Code in the terminal, and presses the paste shortcut he uses everywhere else. The picture doesn't arrive, so he starts describing the layout in words.

On a Mac, Claude Code uses two different keys for pasting. Cmd+V pastes text. Ctrl+V is the one that pastes an image from the clipboard. Leo needs the Control key here, even though Command is the habit.

Dragging the image into the terminal works as well. Either method suits error dialogs, UI mockups, and whiteboard photos, so his screenshot can go straight into the prompt.